**Why can't the new Claude SDKs juggle two logins at once?**

*First week on this project. A teammate says SDK clients for Claude API version `2026-10-21` only take "one credential". What's the reason, and what if I give it none?*

The reason is a shared header. In the SDKs for `2026-10-21`, the API key goes out as `Authorization: Bearer <key>`, and `Authorization` is where the authentication token travels too. With both in the same header, an Anthropic SDK client holds one credential.

Passing nothing in code is allowed. The client then chooses for itself by following the credential precedence order, a ranked list of places to look. In the Python v2 and TypeScript v1 SDKs, that list begins with the `ANTHROPIC_API_KEY` environment variable.